Fallback handlers, routers and per-turn model ID selection are the first suspects when a Claude API application replays an untouched history and still loses its earlier reasoning. Such code can hand the conversation to a model that is unable to read thinking blocks produced by another model. The loss is caused by routing and is not a history edit. Preserved thinking's model check identifies it as `model_binding_mismatch`.